**Reclaiming context from unused definitions**

A single request usually needs only 3–5 tools, yet loading everything up front makes the context window hold the whole library. With five servers connected (Sentry, Splunk, GitHub, Grafana and Slack), definitions alone can take roughly 55k tokens before the task has even started. Loading just the needed few typically brings that overhead down by more than 85 percent. Developers using Claude 4.5 and later models on Claude Platform get this reduction by enabling the tool search tool.